An application built on Claude Managed Agents may need to know when a user's stored credential is archived, is deleted or fails to refresh. For vaults, the beta feature holding those credentials, the way to be notified is to subscribe to webhooks. Among the available events, a failed `mcp_oauth` refresh arrives as `vault_credential.refresh_failed`, and an archived or deleted credential as `vault_credential.archived` or `vault_credential.deleted`. Changes to a whole vault are reported by `vault.archived` and `vault.deleted`.